**Allowing, denying or abstaining before an Agent SDK tool call**

Before a tool runs, a Claude Agent SDK `PreToolUse` callback in Python or TypeScript can either abstain or decide. Abstaining means returning the empty object `{}`, which is not an approval: the call simply goes through the normal permission flow. Deciding means returning one of four values, `"allow"`, `"deny"`, `"ask"` or `"defer"`, within `hookSpecificOutput`. In the same place, an explanation goes in `permissionDecisionReason` and a modified tool input goes in `updatedInput`. The field that carries the four-way choice is `permissionDecision`.